**Q: This is driving me a bit mad. I start a Zoom recording, stop it after about two seconds to test my code, and no file ever shows up. Where is it going?**

It is probably never being saved. The "Known Limitations & Quirks" reference in the Zoom plugin, a partner-built plugin in Anthropic's knowledge-work-plugins repository, states that Zoom recordings shorter than 3-5 seconds will not be saved. A two-second test falls below that range.

Switching recording types won't get around the minimum, because the reference applies it both to cloud recordings and to local recordings made via the SDK. Its advice for capturing very short sessions is to make sure the recording runs for at least 5 seconds, so lengthen your test to that duration before stopping.